# Troubleshooting: offering Claude ZDR to end customers

These entries cover problems that arise when a company sets up zero data retention (ZDR) on Claude models for its own customers, known as end customers.

**The terms can't be found.**
They are listed as **Platform Zero Data Retention terms** in Anthropic's Verification Portal, at portal.anthropic.com/programs/platform-terms. An organization on Claude Models on Google Cloud (Anthropic managed) or Claude Platform on AWS reaches the portal through the Claude Console. When the portal shows no such terms, ask your account team three things: whether your company can offer ZDR, which terms apply, and how to accept them. Companies with no account team put these questions to the Anthropic sales team.

**The terms were accepted for a cloud platform, but nobody knows whether ZDR is on.**
Don't assume that it is. The Anthropic account team might need to set up access, which is why they should be contacted before acceptance. Wait for their confirmation.

**ZDR covers more of Google Cloud than planned.**
On Claude Models on Google Cloud (Google managed), accepting the terms can give ZDR to a whole linked project.

**An AWS account is linked in the Verification Portal but has no ZDR on Amazon Bedrock.**
An existing link doesn't skip the first step. Any account without ZDR begins by requesting access in AWS. AWS might have turned on ZDR for some of your accounts already, and your Anthropic account team can tell you which. Terms you accepted in the version that the portal shows don't need a second acceptance.

**Your own eligibility check doesn't count.**
If Anthropic told you that your end customers apply to Anthropic directly, a separate process applies. On Amazon Bedrock, such customers become eligible only when Anthropic approves them. Send each one an enrollment link and check for approval.